A sports news site has two recurring agent jobs to stop. One wrote daily recaps for a tournament that has ended for good. The other covers a league that is only on its off-season break. The developer building the admin panel planned a single "stop" button for both.

Both jobs are scheduled deployments in Claude Managed Agents (beta), agents run on a cron schedule, and they need different operations. `POST /v1/deployments/{deployment_id}/archive` (ArchiveDeployment) is terminal: the schedule stops and the deployment becomes immutable. That suits the finished tournament. The league job should use `POST /v1/deployments/{deployment_id}/pause`, which suppresses scheduled triggers and can be reversed with unpause. The panel therefore gets two buttons, calling `client.beta.deployments.archive` and `client.beta.deployments.pause` in the TypeScript SDK, with a confirmation step in front of the archive button because it cannot be undone.